# Design note: a cost report for Claude Managed Agents

**Goal.** Show what a team's Claude Managed Agents cost, separating token spend from session time, using the Claude API's beta endpoint `GET /v1/organizations/analytics/cost`.

**Scoping.** Three filters target Managed Agents usage. `agent_ids[]` keeps sessions of specific agents, `deployment_ids[]` keeps sessions that specific deployments started, and `environment_ids[]` keeps sessions that ran in specific environments. Each has a matching breakout: `group_by[]=agent_id`, `group_by[]=deployment_id` and `group_by[]=environment_id`.

**Dimension budget.** `group_by[]` allows at most 5 dimensions. The report uses `agent_id`, `deployment_id`, `environment_id`, `model` and `context_window`, which exhausts the allowance. A sixth, such as `session_id` or `service_tier`, needs a separate request. `cost_type` and `token_type` are exempt from the count and can still be added.

```
GET /v1/organizations/analytics/cost?starting_at=2026-03-01T00:00:00Z&group_by[]=agent_id&group_by[]=deployment_id&group_by[]=environment_id&group_by[]=model&group_by[]=context_window&group_by[]=cost_type&group_by[]=token_type
```

**Cost components.** On its own, `cost_type` gives one row per component: tokens, web search, code execution and `session_usage`, which is Managed Agents session time. On its own, `token_type` gives one row per token type, each marked `cost_type: "tokens"`. Together they produce the per-token-type rows plus the web-search, code-execution and session-usage rows, which is why the report requests both. Neither counts toward `limit`, so the consumer must accept pages longer than the requested size.

**Context tiers.** `group_by[]=context_window` splits cost by context-window pricing tier, `0-200k` or `200k-1M`. A view of only the larger tier adds the filter `context_windows[]=200k-1M`.